**Stopping a Python agent from loading filesystem settings**

To keep a Python agent from loading user, project, and local filesystem settings, the Claude Agent SDK accepts an empty list of setting sources. TypeScript writes this as `settingSources: []`, while Python spells it `setting_sources=[]`:

```python
from claude_agent_sdk import ClaudeAgentOptions

options = ClaudeAgentOptions(setting_sources=[])
```

Check the installed version first. On 0.1.59 and earlier releases of the Python SDK, the empty list behaved as though the option had been left out, which makes an upgrade necessary. An empty list also leaves certain inputs untouched, and those are still read.